**Length targets for Section 8**

Section 8, Study Assessments and Procedures, has a target of 800 lines in the clinical-trial-protocol skill from Anthropic's anthropics/healthcare repository. Within it, Section 8.1 (Efficacy Assessments) is allotted 100 lines. That allotment is split between primary endpoint measurement, which gets 40 lines, and secondary endpoint measurements, which get 60. Claude writes this part of the protocol during Step 4 of the skill.